One question sorts Claude API traffic for cost: is anyone waiting for this response? When the answer is yes, keep the request on the interactive path. When the answer is no, send it through the Batch API, which halves the token price in return for a delivery window of up to 24 hours. The rule covers all such unattended requests.